**Checking a Node MCP server after every change**

After each change to an MCP server written with the TypeScript SDK v2, two things should run: the build and a test of the built result. The test launches the server, behaves as a client by calling the server's tools, and ends with a non-zero exit code if anything fails. Anthropic's mcp-builder skill, kept in the anthropics/skills repository, calls this a self-check script in its Node/TypeScript SDK v2 guide. The example there is run with `npm run build && npm run smoke`. Developers fit its assertions and tool names to their own server.